**To take an issue out of its epic in Jira Cloud, I'd send a DELETE to that epic's issue endpoint, right?**

No, removal is done with a `POST` to a special path. In the Jira Agile API, `POST /rest/agile/1.0/epic/none/issue` removes issues from their epics, with the literal word `none` standing where the epic's ID or key would go. Moving issues into an epic uses `POST /rest/agile/1.0/epic/{idOrKey}/issue`.

```
POST /rest/agile/1.0/epic/{idOrKey}/issue
POST /rest/agile/1.0/epic/none/issue
```

The Jira API reference in the jira-api skill of Anthropic's claude-tag-plugins repository lists `GET` and `POST` as the methods for both paths. It also marks the `GET` issue-list endpoints for epics as deprecated in favour of equivalents under `/rest/software/1.0/`.